**Worked example: reading a document through the MCP Inspector**

Suppose a Python Model Context Protocol (MCP) server exposes a tool named `read_doc_contents`, which takes a document ID and returns the document's text. The goal is to confirm that it works by using the MCP Inspector, the browser-based testing tool included in the Python MCP SDK, already open and connected to the server.

1. **Find the tools.** After connecting, version 1 of the inspector presents a navigation bar with sections such as Resources, Prompts and Tools. Tools is the place to view and try what the server offers.
2. **See the list.** In version 2, which `mcp dev` now starts, the Tools tab shows the server's tools without an extra click. Anyone on version 1 has to press "List Tools" to fill the list.
3. **Select `read_doc_contents`.** Choosing a tool brings up a form for its inputs. Version 1 places this form in the right panel.
4. **Enter the input.** Type a document ID, for example `deposition.md`.
5. **Run it.** Click "Execute Tool" in version 2, or "Run Tool" in version 1.

The inspector executes the tool and displays the outcome, which includes a success status and any data that the tool returned. For this call, a working tool produces a success result along with the text of `deposition.md`. The same sequence of selecting, filling in the form and running applies to any other tool on the server.